Three caveats qualify the zero data retention (ZDR) eligibility of fetching URLs with Claude. First, Covered Models are subject to restrictions. Second, the publisher of a fetched website may keep data about the request, for example the URL and metadata, according to its own policies. Third, dynamic filtering (code that Claude writes and runs to trim content before it reaches the context window) makes `web_fetch_20260209` and newer versions ineligible by default for Legacy ZDR and EFS ZDR. Setting `"allowed_callers": ["direct"]` on the tool disables that filtering. All of this concerns the web fetch tool, which every Claude model supports.